`connection_id` and `user_profile_id` have no place in a revocation request for signing in with Claude, which is a Beta Service. The token response of a sign-in contains no `connection_id`, and a sign-in has no user profile, so the request identifies what to revoke with `token`. For a public client, one that sends no client assertion, the request consists of just `client_id` and `token`. If such a client sends `connection_id` or `user_profile_id`, the revocation endpoint answers with `unauthorized_client`; sending `token` fixes it.